Ingrid is writing a small internal HTTP client for her logistics company, and one method will remove Claude projects. She defines a typed request object and needs to decide which header fields are mandatory and which can be left empty.

For the Delete project endpoint of Anthropic's Compliance API, `DELETE /v1/compliance/apps/projects/{project_id}`, two headers are documented. The first is `anthropic-version`, a string that is not marked optional, so her client sends it on every call. The second is `x-api-key`, an optional string, so she models it as a field that may be omitted.

A request without `x-api-key` looks like this, with the compliance API key passed as a Bearer token:

```bash
curl https://api.anthropic.com/v1/compliance/apps/projects/$PROJECT_ID \
    -X DELETE \
    -H 'anthropic-version: 2026-10-21' \
    -H "Authorization: Bearer $ANTHROPIC_COMPLIANCE_API_KEY"
```

The call hard-deletes the project and returns 409 if chats are attached.